**Finish setup** resumes a bucket connection that you already started in the Claude Console, and **Connect storage** begins a new one. For Enterprise Frontier Safeguards (beta) customer-owned storage on Amazon S3, open the Data retention page, select **Organization** at the top, and look under **Storage destinations**. A storage destination is the Console's record of your bucket. Be signed in to the Anthropic organization whose workspaces will use the bucket, since the IAM roles accept only that organization's ID.